The purchasing agent at a furniture maker "remembers" that a certain supplier is preferred, but the procurement lead cannot recall anyone deciding that. She wants to know whether the note was altered and where it came from.

Context integrity validation, as described in Anthropic's Zero Trust for AI Agents guide, addresses both questions by checking persisted agent context before the agent uses it. It has two parts. Cryptographic hashes detect unauthorized modification of stored content. Source attribution tracks where each memory element originated.

The guide says that together these let organizations identify tampering and quarantine memories derived from untrusted sources. With both in place, her team could use the hash to check whether the supplier note was changed, look up its origin, and set it aside if that origin is not trusted.